**Q: We have one critical service and a pile of routine repos. I thought Claude's Code Review forces a single thoroughness setting on the whole org. Are we stuck with that?**

You aren't stuck. In Code Review, which reviews GitHub pull requests for Claude organizations on Team and Enterprise plans, thoroughness is set by the review level: Quick, Standard, or Deep. An Owner or Claude Ship admin chooses one level for the organization, and they can override it for individual repositories.

For your setup, they could use Quick on a routine codebase and Deep on the critical one. Quick is the fastest level at the lowest cost, while Deep is the most thorough pass, takes the longest, and costs the most.